An engineering manager is deciding whether to recommend an add-on that would let her developers handle project work without leaving their coding setup. She has two questions: how much does it cover, and will the team need to learn a special syntax?

The marketplace listing for the Asana plugin addresses both. It says that the plugin connects Claude Code to Asana's work management platform with "30+" tools for project and task management, meaning thirty or more. These cover creating tasks, tracking project status, managing assignments, searching across workspaces and updating goals. As for syntax, the listing says all of this is done through natural language commands, directly in the development environment, so a developer writes an ordinary request such as "List all sections in the Product Launch project". Use of the plugin requires a one-time setup of one's own Asana OAuth app through `/asana-setup`.